**Reopening and grouping Claude Code sessions in VS Code**

To put a session into a group in the Claude Code VS Code extension, right-click the session. The menu item differs by design: choose **Add to group** or **New group from session** if the New Look setting (`claudeCode.newLook`) is off, and **Move to Group...** if it is on.

To get back to an earlier conversation from a conversation's editor tab, click **Session history** in either design. Should that button be absent while New Look is off, open the conversation from the sessions list.